Comparing versions, collaborating with AI and navigating complex writing projects were the tasks that a refined interface was meant to support, in the forward-looking part of Anthropic's case study on Lex, a writing platform that uses Claude. Founder Nathan Baschez and his team were concentrating on that user experience. By his account, Lex works on its application layer while Anthropic develops better models for it to use.